**Delete connection** is the action that fully disconnects single sign-on (SSO) from a Claude Team plan, Enterprise plan or Claude Console organization. It is reached by clicking "Manage SSO" and looking under **Danger zone**, and it asks the administrator to type DELETE CONNECTION as confirmation. The deletion can't be undone. Before using it, turn off **Require SSO for Claude** and **Require SSO for Console** if they are on, since people can otherwise be blocked from signing in until the change takes effect.